A finance systems analyst sees a record updated after a colleague asked Claude for help in a Slack channel. She wants to know whose login made the change, and whether Claude borrows the permissions of whoever asks.

In a channel, Claude Tag (Claude working in Slack, on Team and Enterprise plans) acts by default with its own service accounts: the Claude app in Slack, the Claude GitHub App on code, and the service account you provisioned in every other tool. It doesn't use the requester's own access for the channel's shared work. Every action taken through the channel's connections is therefore attributable to Claude Tag, which keeps audit clean, and least privilege is a decision made when each tool is connected.

She should look for the provisioned service account. The exception is a member's own connectors serving that member's request, which runs under the member's name.